**Decision guide: memory tool, context editing, or both?**

Two Claude API features address long-running agents, and they solve different problems. The Claude Cookbook tutorial on them (Claude Sonnet 4.6, May 22, 2025) described both as beta.

**Choose the memory tool (`memory_20250818`) when knowledge must carry into a new conversation.** Claude stores what it learns in files and reads them later. In the tutorial's code review demo, Claude Sonnet 4.6 reviewed a threaded web scraper and saved the race condition as a pattern with its symptom, cause, solution and red flags. A fresh conversation then presented an async API client. The model checked memory first and identified the same shared-mutable-state bug without learning it again. The same approach fits a customer support agent that keeps user preferences and common issue resolutions, a research assistant that accumulates domain knowledge across sessions, and a data analysis agent that remembers dataset characteristics and techniques that worked.

**Choose context editing when a single session grows too large.** It clears old thinking blocks and old tool results to save tokens.

**Use both when a session is long and its lessons matter afterward.** Context editing discards the short-term content, while memory files remain intact, persist across sessions and stay available for Claude to query.

**With extended thinking enabled, pick a retention setting** for the `clear_thinking_20251015` strategy:

| Goal | Setting |
|---|---|
| Retain only the last turn's thinking | `"keep": {"type": "thinking_turns", "value": 1}` |
| Preserve all thinking blocks for maximum cache hits | `"keep": "all"` |

A trigger is optional for that strategy, because it clears according to `keep`.